Priya runs a small design studio that pays for a Team plan, and she also keeps a personal Claude Pro subscription for weekend projects. She read that her organization is in charge of the data in Claude and assumed the same arrangement covered both accounts.

It does not follow automatically. The arrangement in which the customer is the "Controller" of the data and Anthropic is the "Processor" is described for Anthropic's commercial products, such as Claude for Work and the Anthropic API. Her studio's Team plan is a Claude for Work account, so it falls in that group. Her Pro subscription is a consumer product. Claude Free, Pro and Max are covered separately, and so is Claude Code when it is used from an account on one of those plans. Priya should check which account she is signed into before applying the commercial description.